Tier relegation can move a Model Context Protocol (MCP) SDK to a lower tier when existing conformance tests on its latest stable release fail continuously for 4 weeks. The threshold depends on the starting tier. A Tier 1 SDK may drop to Tier 2 if any conformance test fails. A Tier 2 SDK may drop to Tier 3 if more than 20% of conformance tests fail. The SDK Working Group decides each case.